**Q: We run on nightly exports, and some mornings one just doesn't show up. What does the morning report in Claude for Manufacturing do then? I'd hate to walk into the meeting with old numbers.**

The daily-production-report skill in Anthropic's Claude for Manufacturing plugin has a rule for exactly this case. When last night's data export did not land, the skill tells Claude to report the gap prominently and never to silently reuse yesterday's data.

Partial data has its own rule. If only one line's export is missing, Claude is told to report on the data that did arrive and to name what is missing, so that no section of the report quietly shrinks.